`inference.model_id_prefix` (`CMA_INFERENCE__MODEL_ID_PREFIX`) is the text that a self-hosted Claude Managed Agents server places before each model ID when it uses the `bedrock` provider. The default is `us.anthropic.`, and it becomes `anthropic.` with `inference.api: messages`. A second `bedrock`-only setting, `inference.list_models` (`CMA_INFERENCE__LIST_MODELS`), defaults to `true` and has the server read Amazon Bedrock's lists of Claude models. Those lists let agents use a model that came out after the server's release.